**Sandboxed commands fail on an Ubuntu workstation**

Lucía, a graduate researcher, moved to an Ubuntu workstation and turned on isolation for the shell commands that Claude Code runs. The isolation doesn't start, and she begins rereading her project settings for a typo. Claude Code shows:

```
Ubuntu's AppArmor restriction on user namespaces stops bubblewrap here
```

The message names the cause, which lies in the operating system. Claude Code's Bash sandbox runs through bubblewrap here, and Ubuntu's AppArmor restriction on user namespaces can stop bubblewrap from running it. Lucía should treat this as a Bash sandboxing problem on that machine and bring the exact message to whoever manages it. Other messages handled under Bash sandbox troubleshooting include `bwrap: setting up uid map: Permission denied`, `bwrap: loopback: Failed RTM_NEWADDR: Operation not permitted` and, on Ubuntu, `apply-seccomp: write /proc/self/setgroups`.